# Briefing: what to check in a Claude Code Action workflow

This briefing is for maintainers who review workflow files that use Claude Code Action, the GitHub action that runs Claude Code on pull requests and issues. It draws on the tips in the action's solutions guide, docs/solutions.md in anthropics/claude-code-action.

**Permissions.** Compare the allowed tools with the job to be done. According to the guide, the common permissions map to four kinds of work. File operations use `Read,Write,Edit`, and Git operations use `Bash(git:*)`. Commenting on a PR uses `Bash(gh pr comment:*)`, while inline comments use `mcp__github_inline_comment__create_inline_comment`.

**Prompt quality.** The guide's best practices can be put as five questions:

1. Is the prompt specific?
2. Does it state the expected output format?
3. Are the success criteria clear?
4. Does it give context about the repository?
5. Is code-specific feedback directed to inline comments?

**Classification setting.** Classification is the step, run after the session ends, that posts real review comments and filters out test or probe comments among the inline comments that were held back. A workflow can switch it off entirely by setting `classify_inline_comments: 'false'` on the action:

```yaml
- uses: anthropics/claude-code-action@v1
  with:
    anthropic_api_key: ${{ secrets.ANTHROPIC_API_KEY }}
    classify_inline_comments: 'false'
```

Where that line is present, no classification of inline comments takes place.